**The malformed-response request isn't in my gateway logs**

*Debugging `API returned an empty or malformed response` during compaction in Claude Desktop on third-party (3P). What do I look for, and what if I can't find it?*

Search the LLM gateway's logs for the non-streaming summary request, the one Claude Code resent with `stream` set to `false` while compacting (summarizing the conversation to shorten it). If you find it, check what the gateway returned, since the message means a success status arrived with a body that wasn't a Messages API response. If the request doesn't appear in the logs, the gateway isn't what answered it. Something in front of the gateway did, such as a proxy, a firewall, or a sign-in page, and that is where to look next.